A party sending a DMCA takedown has to state a belief that the use is unauthorized, and the statute names three possible sources of authorization: the owner, the owner's agent and the law. The exact requirement is "a statement that the complaining party has a good faith belief that use of the material in the manner complained of is not authorized by the copyright owner, its agent, or the law." As quoted in the ip-legal takedown skill of Anthropic's claude-for-legal repository, this wording comes from §512(c)(3)(A)(v).